**Q: Our Claude-based product has been classified as a promptable offering. I'm new to this and was hoping to switch on Enterprise Frontier Safeguards for everybody who signs up. Can I?**

Only for some of them. A promptable offering can serve only eligible end customers with Enterprise Frontier Safeguards (EFS), where "end customers" means your own customers. Timing is part of the rule: each end customer has to be eligible when you first serve them. That means checking an end customer's eligibility before you begin serving them with EFS. The limit comes from the offering's classification, since the promptable or non-promptable label sets which end customers an offering can serve with EFS. The promptable offering's other end customers can still be served with standard data retention and human review.